### Listing projects in the new projects experience from PHP

Analytics users who want a list of projects in the new projects experience got PHP support on 2026-12-03, in beta. The Anthropic PHP SDK release that delivered this beta analytics list was version 1.17.0. It brought one error code alongside the list, named `organization_url_fetch_disabled`. PHP code that relies on either addition needs anthropic-sdk-php at version 1.17.0 or later.